Lowering the effort setting does not reliably shorten what Claude Opus 5 writes to users. That model's default user-facing responses can run long, which departs from the more concise style of Claude's latest models in general. The dependable control is the prompt: include an explicit instruction to be concise. The Claude Opus 5 prompting guide has a sample instruction under "Response length and verbosity."